**Archiving an organization's Workspace through the Claude API**

To archive one of an organization's Workspaces over HTTP, send a POST request to that Workspace's path with `/archive` appended. The path begins with `/v1/organizations/workspaces/`, continues with the Workspace's ID, and finishes with the `archive` segment:

```
POST /v1/organizations/workspaces/{workspace_id}/archive
```

The Claude API endpoint that handles this request is named Archive Workspace.